Label copy for each new beer is a task that a craft brewery hands to an agent. The brewery's job table needs a key and a time for every task, and the developer currently hashes the task wording and stamps it with the laptop's clock. Two beers with identical wording have already collided.

Claude Managed Agents (beta) returns both values itself. A task with criteria goes to a session as a `user.define_outcome` event, which holds a `description` and a required `rubric`:

```json
{
  "type": "user.define_outcome",
  "description": "Write label copy for the autumn lager",
  "rubric": { "type": "file", "file_id": "file_01..." }
}
```

The event is then echoed back with two fields that the developer did not send: `outcome_id` and `processed_at`. The job table can store `outcome_id` in place of the hash and `processed_at` in place of the local timestamp.